`runner.setNextParams(...)` is the take-over method of the tool runner (beta) in Anthropic's Java SDK. The tool runner is the helper that calls the Claude API, executes your tool functions and feeds the results back. In a take-over, your code inspects the tool call in the yielded message and sends the assistant message and a `tool_result` for every call itself. In Java, doing so does stop the tool function from running.

```java
runner.setNextParams(...)
```